A marketing editor has more articles on the calendar than writers to produce them, and each piece must be findable online and suited to the people who buy the product. He wonders how another team divided that work between people and AI. IDC, the technology intelligence firm, gives one pattern. According to Anthropic's October 28, 2026 article, IDC's content marketing team built an assistant in Claude that drafts much of its marketing content. The assistant optimizes the content for search and AI answer engines (SEO/AEO) and checks it against buyer personas and IDC's own research. People handle the final steps: the team edits, proofs and publishes the work. The article says the team publishes content faster this way than it could on its own.